**Troubleshooting: Claude's Analysis Covers Only One Cause**

**Symptom**

You ask Claude why a sales team's performance dropped, and the response concentrates on a single potential cause while other explanations go unexamined.

**Likely reason**

The prompt states the question but leaves the method up to Claude's interpretation. Being specific is one of the most effective ways to improve results: clear guidelines or steps direct Claude toward the output you want and raise both its consistency and its quality.

**Fix**

Add process steps, which are specific numbered steps for Claude to follow. They are particularly useful when you want Claude to think systematically, or to consider several perspectives, before it arrives at a final answer. For the sales question, the steps should cover five areas:

```
Write a one page decision report on our sales team's 30% drop.

Follow these steps:
1. Examine market metrics
2. Examine industry changes
3. Examine individual performance
4. Examine organizational changes
5. Examine customer feedback
```

With this list in the prompt, Claude is guided through conditions outside the company, the people on the team, changes inside the organization and the customers' view, instead of focusing on whichever single cause it might otherwise choose.

**Other tasks that call for the same fix**

Step-by-step instructions suit complex problems in general. Add them to a prompt for Claude when the task involves any of the following:

- Troubleshooting a complex problem
- A decision-making scenario
- Critical thinking
- Any situation in which Claude should look at multiple angles